**Knowledge Graph tools for science in `k12-lesson-differentiation`**

The `k12-lesson-differentiation` skill, published in anthropics/k12-teacher-skills, lists three Learning Commons Knowledge Graph tools as available for science lessons:

```
find_standard_statement
find_curriculum_lessons
find_materials_for_lesson
```

Two other tools, `find_learning_components_from_standard` and `find_standards_progression_from_standard`, do not return data for science standards. The skill tells Claude not to call either of them when it adapts a science lesson into below, at and above proficiency tiers.